**The `autoConnect` deep link in the MCP Inspector**

`autoConnect` is the required CSRF gate of the MCP Inspector web client's deep link. Its value must equal the per-launch session token, which only whatever started the server knows.

```
http://127.0.0.1:6274/?serverUrl=<url>&transport=http|sse&autoConnect=<token>
```

`serverUrl` is the MCP server URL, restricted to `http:` and `https:`, so a crafted `javascript:` or `file:` value is rejected. `transport` is `http` by default or `sse`. A script, a CI harness or the CLI's `--print-handoff` can use the link to reach a connected Inspector in a single navigation.